Which curve, which hash, how many days? An engineer at a 3D-printing marketplace has to produce a signing certificate for claude.ai's connection to an order-status server and is guessing at OpenSSL flags.

The "Your own CA" option of a Claude Enterprise MCP tunnel comes with an exact command for creating a certificate authority (CA) for that tunnel only. Run it with OpenSSL 3, in bash or zsh, in a new, empty directory:

```bash
(umask 077; openssl req -x509 -newkey ec -pkeyopt ec_paramgen_curve:secp384r1 \
  -pkeyopt ec_param_enc:named_curve -nodes -sha384 -days 1825 -keyout ca.key -out ca.crt \
  -config <(printf '%s\n' '[req]' prompt=no distinguished_name=dn x509_extensions=ca \
    '[dn]' 'CN=MCP Tunnel CA' '[ca]' basicConstraints=critical,CA:TRUE,pathlen:0 \
    keyUsage=critical,keyCertSign,cRLSign subjectKeyIdentifier=hash))
```

It writes `ca.key` and `ca.crt`, using an elliptic-curve key on `secp384r1`, `-sha384`, and a lifetime of 1825 days. The inline config supplies the common name `MCP Tunnel CA` and the extensions `basicConstraints`, `keyUsage`, and `subjectKeyIdentifier`. Anyone who can read the namespace's Secrets can read the key once it's deployed.